**The opening of `AuthServiceEventListener.h`**

`AuthServiceEventListener.h` is the header template in the Zoom plugin's Windows Meeting SDK guide (`anthropics/knowledge-work-plugins`). It begins with `#pragma once`, then includes `<windows.h>`, `<cstdint>`, `<auth_service_interface.h>` and `<iostream>` in that order. A `using namespace ZOOM_SDK_NAMESPACE;` directive follows, and only then comes the class, which derives publicly from the SDK's `IAuthServiceEvent` interface.

```cpp
#pragma once
#include <windows.h>
#include <cstdint>
#include <auth_service_interface.h>
#include <iostream>

using namespace ZOOM_SDK_NAMESPACE;

class AuthServiceEventListener : public IAuthServiceEvent {
```